**Spacing of calls to Test a Telemetry Destination**

The Claude API endpoint `POST /v1/organizations/telemetry_destinations/{destination_id}/test` expects a wait of 10 seconds between tests of one destination. If a second request for the same destination arrives sooner, the API may answer it with status 429. A script that tests one telemetry destination repeatedly should therefore pause for 10 seconds after each call before it sends the next.